Secret `auth` fields are the parts of a Bundle credential that the Claude Tag API (beta, Claude Enterprise organizations only) leaves out of its responses. They include the `value` of every header in a `bearer` credential, the `username` as well as the `password` in a `basic` credential, and the `key` in a `gcp_service_account_key` credential. Fields without the secret marking remain visible, such as a header's `name` or the `scope` and `subject` of a Google credential.